`message.structured_output` holds an agent's validated JSON in the TypeScript Claude Agent SDK, and it is read only after a four-part check inside the `for await` loop over `query()`:

```typescript
if (message.type === "result" && message.subtype === "success" && !message.is_error && message.structured_output) {
  console.log(message.structured_output);
}
```

The condition confirms, in order, that the message is a result message, that its subtype is `"success"`, that it isn't flagged as an error, and that structured data is present on it.